To have a task resume by itself after a claude.ai usage limit resets, leave the Claude Code session running. Quitting drops the countdown, and it is not restored when you come back to that session. Typing a new message also takes priority over the countdown: the message goes out right away. When that message is itself stopped by the limit, it remains in the conversation and a new countdown begins. These rules belong to automatic continue, the usage-limit wait in Claude Code v2.1.234 and later.